`fallbackModel` is a Claude Code setting, added in version 2.1.166, that configures up to three fallback models. They are tried in order when the primary model is overloaded or unavailable. In the same release, the `--fallback-model` flag started applying to interactive sessions too. Claude Code also began retrying a turn once on the fallback model when the API rejects an unexpected non-retryable error. Auth, rate-limit, request-size and transport errors are excluded from that retry and still surface immediately.